A request body containing `max_tokens: 0`, `fallbacks`, `server_timeout_minutes`, `speed` or `stream` uses a setting that Claude's asynchronous bulk processing does not support. The same goes for a request that depends on async tools. Apart from this small group, almost anything that a developer can send to the Messages API, including the majority of beta features, is also accepted by the Message Batches API.